The billing module of a subtitle translation service stops its internal timer the moment the agent declines a request or hits an error. Its totals then come out lower than the usage that the platform reports.

The timer stops too early for a Claude Managed Agents (beta) session with async tools. In these sessions the agent makes tool calls from short scripts, and those scripts can stay open after a model refusal or an error stops the agent. Open scripts can keep the session `running`, and session runtime accrues for as long as they work. Runtime can also accrue while the server has paused the scripts, so a pause doesn't prove that the clock has stopped.

The module should follow the session's status instead of the agent's last turn, since runtime accrues while the session is `running`.